Law Student, Legal Clinic and Legal Builder Hub are three of Anthropic's 12 legal plugins for Claude. Law Student provides Socratic drilling, case briefs, IRAC (issue, rule, application, conclusion) grading, and bar preparation with jurisdiction-specific distinctions. Legal Clinic manages client intake, deadline tracking, case memos, and the supervisor review queue. Legal Builder Hub finds and installs community-built legal skills, which are reusable instructions for Claude, from public registries, and it runs a security review, license check, and freshness check on every install and update.